`sort_keys=True` is the argument that makes Python's `json.dumps(d)` safe to use in a prompt prefix cached by the Claude API. Without it, serialization is non-deterministic, and the rendered bytes can differ from one request to the next. Iterating over a `set` to build prompt text carries the same risk. Claude's prompt cache is keyed on exact bytes, so either pattern silently turns hits into misses.

```python
catalog_text = json.dumps(d)                  # bytes may differ between requests
catalog_text = json.dumps(d, sort_keys=True)  # deterministic
```